Marta writes Python for a university library and is about to connect its catalog to an AI assistant. She opens the official description of the protocol she plans to use, finds it full of TypeScript, and worries that she must learn that language and run those files before her project will work.

She doesn't need to run them. The Model Context Protocol (MCP) specification writes its message types in TypeScript for convenience, because TypeScript offers a clear way to describe data structures and types. Those definitions are not executed as TypeScript code. What MCP clients and servers really exchange are JSON messages, and the TypeScript describes their structure. Marta can read the definitions as a reference for the shape of each message. The Python SDK for MCP lives in its own repository, separate from the specification.